**Getting and refreshing tokens for an unattended MCP client**

A client using MCP's OAuth Client Credentials extension has to obtain an access token before connecting to the server and replace it before it expires. Client credentials tokens typically have shorter lifetimes than user-delegated tokens, so refresh logic matters for long-running workers. Developers working in TypeScript or Python do not need to write either step by hand, because acquisition and refresh happen automatically in the built-in client credentials support of the official Model Context Protocol SDKs for those two languages.